Someone in a Claude chat who wants to know which energy supplier is cheapest for their consumption, or who would like personal switching advice, can ask for either through a plugin in the Claude marketplace. That plugin is Overstappen.nl, which covers Dutch energy contracts. By the account of its listing, all of this happens "zonder de chat te verlaten", Dutch for without leaving the chat.